Sending `auto_install` for a target that already holds `auto_install` leaves everything as it was in the Plugins API for Claude Enterprise organizations. Sending `required`, `available` or `not_available` instead replaces the value, and a target with no setting yet gets a new one; either way the response is the setting. All of this goes through `POST /v1/organizations/plugins/{plugin_id}/installation_settings/{target}` with `write:plugins`, for an organization-owned plugin. The value travels in the body's single, required field, `installation_preference`.